**`requestState` and replay or hijacking attacks**

`requestState`, the server's opaque state string that clients echo on retry, carries a replay and hijacking risk that Model Context Protocol proposal SEP-2322 (created 2026-02-03, Final) warns about: an authenticated attacker resends state originally sent to a different user. If the state contains any data specific to the original user, two obligations apply. The server MUST use some mechanism to cryptographically bind the data to that user, and it MUST verify that the `requestState` sent by the client is associated with the currently authenticated user.